**Hunting for an enum that means "this tool hasn't finished yet" in TypeScript and Ruby. What's it called?**

You don't need an enum. In the TypeScript and Ruby SDKs for the Claude Messages API, you write the plain string `status: "running"` on the `tool_result` block. In TypeScript, that block has the type `Anthropic.ToolResultBlockParam`.

```typescript
status: "running"
```

```ruby
status: "running"
```

That field is what makes a call async. You answer the slow call right away with the running result, Claude keeps working, and you send a second `tool_result` for the same call when the work is done. The tool's definition stays as it is, but the wait tool must be declared in `tools`. Leave `is_error` off the block, because it can't appear together with `status`.